Key-value string pairs such as `"env": "prod"` and `"team": "platform"` appear in the sample `Workspace` object for the Claude API's Get Workspace endpoint, collected in an object called `tags`. The hex color `"#6C5BB9"` in the same sample is the value of `display_color`. Two timestamps are also present: `"2024-10-30T23:58:27.427722Z"` is stored in `created_at`, and `"2024-11-01T23:59:27.427722Z"` is stored in `archived_at`.